# Pull Request: Trigger Tool Result Clearing by Call Count

**Summary.** Our document agent uses the `clear_tool_uses_20250919` strategy of context editing (Claude API, beta header `context-management-2025-06-27`) to drop old tool results. So far it has passed only the strategy type, which means the defaults applied: clearing started after the prompt exceeded 100,000 input tokens, and the 3 most recent tool use/result pairs were kept. We want the threshold tied to the number of tool uses instead.

**Change (Python SDK).**

```python
context_management={
    "edits": [
        {
            "type": "clear_tool_uses_20250919",
            "trigger": {"type": "tool_uses", "value": 20},
            "keep": {"type": "tool_uses", "value": 4},
        }
    ]
}
```

**Why this is valid.** `trigger` takes its threshold in one of two units. `input_tokens` measures prompt size, and `tool_uses` measures how many tool uses have accumulated. This change moves from the first unit to the second.

**What reviewers should check.** The two values share a unit now but do different jobs. The 20 in `trigger` is the threshold that must be exceeded for clearing to start. The 4 in `keep` is how many recent pairs remain afterward, with removal beginning at the oldest interaction.

**Unchanged behavior.**

- `clear_tool_inputs` is still omitted and therefore `false`. Results of older calls are cleared, while the calls themselves and their parameters stay where Claude can read them. Clearing the parameters too would require changing that option.
- Any tool call that we answer with `status: "running"` is not cleared, and neither are its results. That holds for the new `trigger` and `keep` values as it did for the defaults, and no other option of this strategy overrides it.